Customers of a kitchen-remodeling service compare contractor quotes in a chat. One customer sends two quotes in the opening message and a third quote several turns later. When an answer refers to source number 2, the app searches only the newest message, finds a single file there, and crashes.

The app relies on citations in the Claude API, where `document_index` tells which document a passage came from. That index is 0-based and counts every document content block in the request, across all messages. It doesn't reset when a new message begins.

Here the two opening quotes are 0 and 1, and the later quote is 2. To resolve a citation, the developer should walk through the request's messages in order, collect each document block into one flat list, and look up `document_index` in that list.